**Q: What are the rules for the description in a Claude skill? I've written one sentence about what mine does and I'm not sure that's enough.**

That isn't enough yet. According to Anthropic's "The Complete Guide to Building Skills for Claude," the required `description` field in a skill's YAML frontmatter must state both what the skill does and when to use it, meaning its trigger conditions. It must be under 1024 characters and contain no XML tags (< or >). Include specific tasks users might say, and mention file types if they are relevant. The guide recommends this structure:

```
[What it does] + [When to use it] + [Key capabilities]
```